**Q: I'm new to administering our Claude organization. Can a member's request for more spend get approved without any admin touching it?**

It can, under the organization's auto-approval setting. In the Claude API's beta organization endpoints, a spend limit increase request has a `resolution` variant for automatic approval. In that case the member's per-user limit for the request's `period` (daily, weekly or monthly) is raised by a fixed amount for the rest of that period.

The raise is temporary. While it is in place, the limit's `auto_raise` field says when it expires, through its `expires_at` value. Only a Claude Enterprise member's per-user limit can carry such a raise. Requests resolved any other way, such as by an API call or an admin in claude.ai, have a `resolution` with `type: "decision"`.